In Anthropic's Small Business plugin, the diagnostics reference of the ad-manager skill says a brand-new ad campaign needs at least 7 days before it is judged, because platforms need a learning period. Shifting budget between campaigns needs 30 days of both running. Below its minimum data thresholds, the skill tells Claude to say so, and it gives this example wording: "Two weeks and 9 leads is not enough to call this. Here's what it looks like so far, and what I'd want before changing anything."